**Uploading files for Zoom events**

Multipart uploads for Zoom events involve two paths. A POST to `/zoom_events/files/multipart/upload` initiates and completes the multipart file upload, and a POST to `/zoom_events/files/multipart` (`uploadMultipartEventFile`) uploads the events multipart files. An events file can also be uploaded through the shortest path, whose operation ID is `uploadEventFile`:

```
POST /zoom_events/files
```

These three POST calls are all of the Files tag in the Zoom Events API inventory kept by the Zoom plugin in Anthropic's `knowledge-work-plugins` repository.